**`BetaCompactionBlock.Content` is null on failure (C# SDK, beta)**

`BetaCompactionBlock.Content` is a property of the compaction block that can appear in a Claude API response when the compaction beta (`compact-2026-01-12`) is used from the Anthropic C# SDK. It is null if compaction failed. The expression `compaction.Content is not null` therefore reports whether compaction succeeded, and it does so without printing the content.

```csharp
if (block.TryPickCompaction(out BetaCompactionBlock? compaction))
{
    Console.WriteLine($"compacted: {compaction.Content is not null}");
}
```